**Q: We run Claude Desktop on third-party, and our egress entries pin ports. The ones for Azure DevOps and CodeCommit end in `:22`. What do those need when we drop Git over SSH?**

For Claude Desktop on third-party (3P), an allowed-hosts entry for Azure DevOps or AWS CodeCommit that ends in `:22` is the signal to allow that service's HTTPS host on port 443. The HTTPS host is the one in the repository's `https://` URL. For Azure DevOps, it can be a name such as `dev.azure.com` or `your-org.visualstudio.com`.

Look for these entries in `allowedEgressHosts`, or under its earlier name `coworkEgressAllowedHosts`. The switch is needed because Git over SSH will stop working with both services in chats and tasks, with January 4, 2027 as the date to be ready. Users also need HTTPS credentials and updated remotes.